**Do you need `javascript_exec`? A checklist for browser use developers**

Among the 31 members of the Claude API's browser use tool (`browser_toolset_20260801`), `javascript_exec` executes its `text` as JavaScript inside the page and hands back the last expression's value as text. It ships disabled, and it should be left off unless the task requires it. Before enabling it, see whether a narrower member already does the job.

**You want to set a field's value.** Use `form_input`, which is on by default. It takes a `RefTarget` (a reference to an element) and a `value`, and sets the element directly. Send a boolean for a checkbox, and the option's value or its visible text for a select. Strings and numbers are accepted too.

**You want a tooltip or menu to appear.** Use `hover`. It places the pointer over a referenced element or a coordinate and does not click. If all you have is a position, `mouse_move` also works, but it takes coordinates only.

**You want to see script errors.** Enable `read_console`. It returns the log, warning and error lines that the tab has gathered since the last read, one per line.

**You want to see what the page requested.** Enable `read_network`. Each line gives one request's method, URL, status, MIME type and timing, again counted from the last read.

**You need a computed value that none of these can supply.** Enable scripting:

```json
{
  "type": "browser_toolset_20260801",
  "configs": { "javascript_exec": { "enabled": true } }
}
```

Members left out of `configs` keep their defaults, so this entry leaves `read_console`, `read_network` and `file_upload` disabled. Run the browser in a dedicated container or virtual machine with minimal privileges and a fresh profile that holds no credentials.